**Q: What does the S&P Global earnings preview report record for facts found through search, like analyst upgrades or consensus EPS commentary?**

Three things per entry: an excerpt of the text, a link to the source URL that Kensho search returned, and the query that was run. The report template for the earnings-preview-beta skill (S&P Global plugin, anthropics/financial-services repository) applies this format to two appendix groups, Estimates & Consensus and News & Analyst Commentary. Its sample queries are:

```
search("[TICKER] earnings estimates consensus EPS revenue upcoming quarter")
search("[TICKER] analyst ratings price target upgrades downgrades")
```

The first appears with the Consensus EPS row and the second with an analyst upgrade row. The link text carries the source title or publication name, and the news entry adds a date.